**Keeping a design or deck when you change computers**

To keep a design or deck that Claude made, export it separately before you move your Claude Desktop data in Claude for Government. Designs and decks are artifacts, and artifacts don't reach the new computer with the rest of your data. Only the output files they were built from make the trip, because that is all the export zip file holds of them.